With a demo in an hour, a machine learning engineer reopens an older SSH remote session in Claude Desktop and is stopped by the card "This session needs your organization's launcher". The administrator who could repair the host's configuration is away, and the engineer cares more about working on that server than about that particular conversation.

The card offers a way forward. Claude Desktop shows it only if a new session can use an AWS or Google sign-in on the host, so the engineer can select **New session**. The new session uses that sign-in, if the host has one. The older session is a separate matter: a launcher started it, or the session it was made from, and continuing it requires that the host still names the launcher and that `claudeCodeProcessWrapperEnabled` is on.